**`BetaDeletedUserProfile`**

`BetaDeletedUserProfile` is the object that the Claude API returns from its Delete User Profile endpoint, `DELETE /v1/user_profiles/{user_profile_id}`. That endpoint removes a user profile, for example after the end customer has closed their account, and it is documented in the beta section of the Claude API reference. A caller who deletes a profile should expect this object as the return value.